# Following the CA key through the three MCP tunnel certificate options

An MCP tunnel in Claude Enterprise relies on a tunnel stack whose proxy has a server certificate, with a certificate authority (CA) behind it. Three options exist for these certificates: a setup token, your own CA, and your own server certificate. What separates them is how much work is left to the stack's setup component. Tracking the location of the CA key is a useful way to learn them.

**With a setup token,** the key is in the deployment. The setup component creates the CA and adds it, and the same component issues the server certificate and handles its renewal.

**With your own CA,** the key is also in the deployment, even though the CA came from you. You create the CA and an Owner (Owner or Primary Owner) adds it in claude.ai. Issuing and renewing the server certificate remains the job of the setup component.

**With your own server certificate,** the key stays in your own certificate system. The CA is again created by you and added by an Owner, but now you issue the server certificate. Checking and renewing that certificate therefore fall to you.

One pattern runs through all three. In both options where the setup component issues the server certificate, the CA key sits in the deployment. In the one option where you issue it, the key is elsewhere.

This settles a point that is easy to get wrong. Bringing your own CA does not keep the CA key out of the deployment. If the key must stay out, your own server certificate is required, since a setup token and your own CA alone both leave the key inside the deployment.